Sorting an array before storing it looked harmless, until the append-only check at a museum audio-guide company began failing. The developer had also been hunting for a numeric size field in the reply.

The reply is a consistency proof from the Access Transparency transparency log (beta, Compliance API), fetched at `GET /v1/compliance/transparency_log/consistency?from={size}`. It has three fields:

- `type` is always `transparency_log_consistency_proof`.
- `hashes` is an array of base64 strings in RFC 9162 order, so the code should keep the order as served.
- `checkpoint` is a string containing the latest signed checkpoint, the signed statement that the proof extends to.

The tree size is carried inside the `checkpoint` string. In a value that begins `axt.anthropic.com/25f6429a-3293-49bf-afed-cb312911554b\n1207\n`, the size is 1207, on the line after the origin.